`CLAUDE_CODE_PLUGIN_KEEP_MARKETPLACE_ON_FAILURE`, set to `1`, changes what Claude Code does when a plugin marketplace refresh can't reach or authenticate to the remote. Claude Code skips the re-clone attempt and keeps using the existing marketplace checkout. The variable is useful in offline or airgapped environments, where re-cloning would fail the same way the refresh did.

```bash
export CLAUDE_CODE_PLUGIN_KEEP_MARKETPLACE_ON_FAILURE=1
claude
```